**The `citations` field on a `search_result` block**

The `citations` field controls whether Claude cites a search result, which is a retrieved document sent through the Claude API. Claude cites a search result only if citations are enabled on it, so every `search_result` block needs this entry, shown in Python:

```python
"citations": {"enabled": True}
```

The setting has to be consistent across the request. If some search results have citations enabled and others don't, the API returns an error.